An office administrator at a dental practice uses Claude.ai to draft letters and has run into a problem with the app. She has never connected any outside servers or tools to it. A web search leads her to a GitHub repository with "Claude.ai" in its title, and she considers posting her problem there.

That repository, anthropics/claude-ai-mcp, titled "Claude.ai MCP Integration", is the wrong place for it. It is the communication hub for integration of the Model Context Protocol (MCP) in Claude.ai, covering topics such as connecting MCP servers, session management and token handling for those servers. General Claude.ai issues that are unrelated to MCP are outside its scope.

The repository directs those non-MCP issues to support.anthropic.com. Since the administrator's problem involves no MCP server or integration, support.anthropic.com is where she should take it.